**Quarterly cleanup: auditing App Attest integrations**

An app integration is the Claude Console record that lets an iOS or macOS app call the Claude API from the device with App Attest. Organizations that ship several apps accumulate these records, and a periodic audit catches those that belong to retired apps.

**Take inventory.** Open the App integrations page at `platform.claude.com/keys/app-integrations`. There is no need to visit workspaces one by one, because the list spans the whole organization and a **Workspace** column names the home of each integration. To review one team's apps at a time, choose its workspace in the **Workspace** filter.

**Sort each row.** An integration can hold several bundle IDs, so ask about all of them.

| Finding | Action |
|---|---|
| Every bundle ID belongs to a retired app | Revoke |
| The app is compromised | Revoke, then plan a replacement integration |
| One bundle ID is retired, another is live | Weigh it first: revoking cuts off both |
| All apps are live and healthy | Leave it |

**Revoke.** At the end of the row, open the **More actions** menu (three dots), select **Revoke**, and confirm. The integration's outstanding tokens are revoked, and devices can no longer request new ones.

**Know the cost of a mistake.** There is no undo. If a live app was cut off in error, the revoked integration cannot be brought back. Recovery takes a new app integration, which has its own client ID (`clid_...`), plus an update to the app so that it uses that ID.